**How a matter is described on file**

Who the parties are, what type of matter it is, the key facts in 2–5 sentences, any matter-specific overrides, related matters and notes on confidentiality: these six topics each get a heading in the record that Anthropic's employment-legal plugin keeps for a client engagement. Above them sit the slug, the opened date, the status and a confidentiality level of standard, heightened or clean-team. At the very top is a work-product header whose form depends on the user's role as set in the plugin configuration. The matter-workspace skill in the claude-for-legal repository defines this layout as its `matter.md` template.